**I always read a 404 as "wrong ID." Does that hold for Compliance API local session transcripts, and what happens to old sessions?**

A 404 is broader here. `GET /v1/compliance/apps/sessions/local/{session_id}/messages` (Claude Enterprise) returns 404 Not Found when every call in the session has aged past retention, when the session doesn't exist, when it belongs to an organization your key cannot read, or when zero data retention is in effect for it. A malformed session ID gets 400 Bad Request instead.

Partly expired sessions still return a transcript. If only the earliest calls have aged out, it opens with a single placeholder whose `provenance.type` is `content_unavailable` and whose `reason` is `retention_elapsed`, and the retained messages come after it.